**Implementing MCP sampling without context support**

A Model Context Protocol (MCP) client can implement sampling while leaving out context inclusion, which makes the client simpler to build. Context support is explicitly optional under SEP-1577 (created 2025-09-30), a finalized proposal that set out to incentivize context-free sampling implementations and that doesn't reflect later protocol changes. It reached this result by soft-deprecating values other than `"none"` for the `sampling/createMessage` param `includeContext`.